A colleague's snippet gets pasted into a parking-permit helpdesk bot because it "already talks to Claude on Google". It constructs `AnthropicVertex`. The city department, however, subscribed to the Claude service that Anthropic operates through Google Cloud.

The snippet targets a different product. `AnthropicVertex` is the client for Claude on Vertex AI, now called Claude Models on Google Cloud (Google managed), and that offering has its own endpoints, request format and feature set. The department's subscription is Claude Models on Google Cloud (Anthropic managed), whose client in Python and TypeScript is `AnthropicGoogleCloud`, currently in beta.

For the bot, written in Python, the fix is an install and a different constructor:

```bash
pip install -U "anthropic[google_cloud]"
```

```python
from anthropic import AnthropicGoogleCloud

client = AnthropicGoogleCloud()
```

Model IDs on this platform are the Claude API's, such as `claude-sonnet-5-6`, without a prefix or an `@` date separator.